# Seeing how people are routed in Claude for Government

A Claude for Government tenant can hold several organizations, and routing rules decide which one each person joins. A routing rule says "if a person matches this condition, place them in this organization." Sign-in rules run whenever someone signs in. Provisioning rules run when the agency's directory creates or updates someone through SCIM. The tenant's Identity and access page gives tenant administrators three views into the results.

**Preview routing** answers a hypothetical question. The administrator enters an email address and sees how its owner would be routed, and nothing in the tenant changes. The result goes through the rules in order and reports an outcome for each one. It covers sign-in, and it also covers directory provisioning when SCIM is connected. The preview has one limit: for someone who already has an account, it identifies the matching rule but does not say whether that person would be moved or refused.

**Rejected sign-ins** is a record of real attempts. It lists people who tried to sign in and were turned away, for instance because no rule matched them, and each entry shows who it was and when it happened. The **Test in preview** action on an entry carries that person's email address into the preview.

**Synced, not routed** looks at the directory side. It sits in the **Provisioning rules (SCIM)** section, which the console shows once SCIM is connected, and it lists directory entries that are not yet linked to an account. An entry here does not always mean that someone is locked out. A person who already has an account goes on signing in. A new person can sign in as soon as a sign-in rule covers them or a provisioning rule places them.